`input_tokens` is the attribute to read on the result of `client.messages.count_tokens()`, the Anthropic Python SDK method that counts a prompt's tokens before a request is made. The method is given a `model` and a `messages` list.

```python
from anthropic import Anthropic

client = Anthropic()

count = client.messages.count_tokens(
    model="claude-opus-5-6",
    messages=[{"role": "user", "content": "Hello, world"}],
)
print(count.input_tokens)  # 10
```

For this single user message, "Hello, world", counted with `claude-opus-5-6`, Anthropic's example shows a value of `10`.